An elevator maintenance firm wants an assistant that takes in years of service logs for a building in one request and writes a long modernization report. The finance manager has one worry: the price she saw was labeled introductory, and she fears that it has since gone up.

Claude Sonnet 5 fits the size requirement. It launched on June 30, 2026 under the model ID `claude-sonnet-5`, with a 1M token context window for the material and up to 128k output tokens for the report.

On price, the launch rate was $2 / $10 USD per MTok (million tokens). That introductory pricing was made the standard price on August 10, 2026. One caution belongs in her estimate: Claude Sonnet 5's new tokenizer produced approximately 30% more tokens for the same text, with the exact increase depending on content and workload shape.